The roadmap for a construction site-reporting app is full. It already turns daily logs into a Claude-written digest, a chat panel for foremen is live, and photo uploads are next. The lead developer wonders whether sorting these features by how freely customers can steer Claude deserves time now.

On Claude Platform, that sorting is the promptable versus non-promptable classification. It comes into play when a company offers its own customers (end customers) Enterprise Frontier Safeguards (EFS) or, on certain models, zero data retention (ZDR). Three circumstances raise its importance: wanting to serve end customers who aren't eligible, using Claude in more than one way within a product, and planning to change what end customers can enter or see. This app meets the last two, so if it offers EFS or ZDR, the digest and the chat each need a classification, revisited before uploads are added.